**Q: My Claude Code plugin hook handles `tool.check`. Can it tell whether a subagent or the main session is asking for permission, and what the organization requires?**

Both pieces of information became available in Claude Code 2.1.290. That release added `agentId` to the `tool.check` event of plugin hooks, so a hook can distinguish a subagent's permission check from a check made by the main session. For the organization's side, the same version added `ceiling` to the question and to the verdict that a mod's `tool.check` hook reads. The `ceiling` value names the approval that an organization requires for a tool. Look at `agentId` to learn whose check it is, and at `ceiling` to learn which approval the organization demands.